Migrating live conversations to a newer model needn't sacrifice the reasoning stored in their `thinking` blocks. Work begun on Claude Haiku 5.5, Claude Sonnet 5.5, Claude Opus 5 or 5.5, Claude Fable 5 or 5.1, Claude Mythos 5 or 5.1, or an earlier Opus, Sonnet or Haiku model keeps its reasoning when it lands on either of two destinations, which also read one another's blocks. Preserved thinking treats each such switch as an upgrade, on any platform offering both models. The destinations are Claude Fable 5.2 and Claude Mythos 5.2.